In Claude Managed Agents, Claude acts as an autonomous agent, and the developer's part is to define that agent, start a session, and then exchange events with the agent as it works. Agents, environments, sessions, and events are the core concepts to learn. A newcomer can begin directly on self-hosted Managed Agents, where the service runs on their own infrastructure, because prior use of the Anthropic-hosted service is not required.